# Design note: packaging our team standards for Claude Code

**Context.** Our web team has several bodies of guidance that matter only for certain tasks: brand guidelines with fonts and colors, code review standards, a documentation template, and a debugging checklist for our framework. We want Claude Code to follow them without each developer pasting them in.

**Decision.** Each body of guidance becomes a Claude Code skill. A skill is a folder of instructions and resources that Claude Code can discover and use to handle a task more accurately, and it is defined by a `SKILL.md` file whose frontmatter carries a name and a description.

**Reasons.**

*The content fits.* Skills are at their best with specialized knowledge tied to specific tasks. Review standards, brand guidelines, documentation templates, framework debugging checklists, and commit message formats all fall in that category.

*Context use stays small.* Claude Code starts by loading only each skill's name and description, so the skills do not fill the context window. A developer chasing a bug does not carry the PR review checklist in context, because it loads when a review is requested.

*Nobody has to remember a trigger.* We considered slash commands, but those must be typed explicitly. A skill is applied when Claude recognizes the situation.

**Location.** The skills go in the repository's `.claude/skills` directory as project skills. That directory is intended for team standards, with company brand guidelines, preferred fonts, and web design colors as typical contents.